**Code review: optional and placeholder fields in artifact activities**

This Python function summarizes one item from the `data` array of the Compliance API's `GET /v1/compliance/activities` response.

```python
def summarize(a):
    t = a.get("type")
    if t == "claude_artifact_invite_role_updated":
        return f'{a["invitee_user_id"]}: {a["role"]} -> {a["previous_role"]}'
    if t == "claude_artifact_invite_accepted":
        return f'{a["invitee_email"]} accepted'
    if t == "claude_artifact_moved":
        src = a.get("previous_parent_claude_artifact_folder_id") or "no folder"
        dst = a["parent_claude_artifact_folder_id"]
        up = a.get("member_raised_count") or 0
        return f"{src} -> {dst}, {up} raised"
```

**The arrow points backward.** On a role update, `previous_role` is the access level before the change (for example `commenter`) and `role` is the level after it (for example `reader`). Swap them, and read the optional `previous_role` with `.get`.

**`invitee_user_id` can be missing.** It identifies the outside account that had accepted the invitation, so it is absent while the invitation is pending. Direct indexing fails for those updates.

**The accepted address may not be real.** If an account with a different address accepted the invitation, `invitee_email` is a placeholder ending in `@accepted-by-link.invalid`. Look up the `claude_artifact_invite_created` activity with the same `claude_artifact_invite_id` to get the address the invitation was sent to.

**The two folder fields need different handling.** `parent_claude_artifact_folder_id` is the `cfld_...` ID of the folder after the move and is absent when the artifact was left in no folder, so use `.get`. An absent `previous_parent_claude_artifact_folder_id` has two possible meanings, no earlier folder or an undetermined one. The label should say "none or unknown".

**`or 0` hides unknowns.** `member_raised_count` and `member_lowered_count` count people whose individually shared level, through the holding folder and the folders containing it, ended higher or lower. These two, along with `member_gained_count` and `member_lost_count`, are absent when they could not be determined. Print "unknown" in that case.